**`server-side-fallback-2026-06-01` compared with `server-side-fallback-2026-07-01`**

`server-side-fallback-2026-06-01` is the narrower of two `anthropic-beta` values for the Claude API's `fallbacks` parameter, which re-runs a declined request on another model. It covers only the array form, such as `"fallbacks": [{"model": "claude-opus-4-8"}]`. The value `server-side-fallback-2026-07-01` accepts that array as well as the scalar form `fallbacks: "default"`. These two are the complete set: a `server-side-fallback-*` value with any other suffix makes the API return a 400.